An operations coordinator at a small logistics firm keeps Claude open for most of the working day and also looks after a set of automated workflows built in Whenever. Switching back and forth to adjust those workflows breaks up the day, so the coordinator wonders whether the work can happen inside Claude instead.

The Claude marketplace lists a plugin called Whenever for this. Its listing describes it in one line: "Build and manage Whenever workflow automations from Claude." That covers creating new automations as well as managing the ones that already exist. To get it, the coordinator opens the listing at claude.com/marketplace/plugins/whenever and selects "Add to Claude," which opens in a new tab.